**The `type` field of a content block**

`type` is the field that tells the Claude API what a content block contains. Content blocks are the items in a message's `content` list. Setting `type` to `"text"` makes a text block. Setting it to `"image"` makes an image block, which holds a JPEG, PNG, GIF or WebP image. Setting it to `"document"` makes a document block, which holds a PDF. A text block written in Python looks like this:

```python
{"type": "text", "text": "How many birds are in this picture?"}
```